**`chat:newline` and `added_dirs` in Claude Code 2.1.47**

`chat:newline` is a keybinding action for configurable multi-line input, added in Claude Code 2.1.47 (anthropics/claude-code#26075). `added_dirs` arrived in the same release (anthropics/claude-code#26096) as an entry in the `workspace` section of the statusline JSON. It exposes the directories that were added with the `/add-dir` command, so external scripts can see them.